**Self-check: true or false on Anthropic Human Review settings**

These statements concern Claude Platform workspaces. Anthropic Human Review lets a small Anthropic team review what automated safety monitoring finds. Enterprise Frontier Safeguards (EFS) lets an organization bring its own storage and do its own review.

**1. Turning off Anthropic Human Review means that Anthropic stops storing Batch API batches.**
False. Batches are stored by Anthropic with the setting on and with it off.

**2. In an EFS workspace, the organization's reviewers can examine batch requests.**
False. Anthropic stores those batches as well, and the organization's team can't review the requests in them.

**3. EFS covers the prompts and responses inside a Claude Managed Agents session.**
False. Each session's data, prompts and responses included, is stored by Anthropic and lies outside EFS coverage.

**4. An app that relies on App Attest needs a workspace where Anthropic Human Review is on.**
True. App Attest doesn't function once review is turned off for the workspace.

**5. An organization can enforce the review setting for workspaces that it creates later.**
True. A workspace policy, set on the organization's Data retention page (platform.claude.com/data-controls/retention), enforces Anthropic Human Review settings across new workspaces.

**6. Because EFS supplies the organization's own storage, it moves all data away from Anthropic.**
False. Items 2 and 3 name two kinds of data that Anthropic continues to store: Batch API batches and Claude Managed Agents session data.